**Headers of Redact a Memory Version (Claude API, beta)**

Redact a Memory Version, the Claude API's beta endpoint for redacting one entry in a memory's history, accepts three optional headers. `anthropic-version` is a string, `anthropic-beta` is an array of AnthropicBeta values, and `anthropic-workspace-id` is a string. In a curl request to `POST /v1/memory_stores/{memory_store_id}/memory_versions/{memory_version_id}/redact`, the first two are sent with these values:

```bash
-H 'anthropic-version: 2026-10-21' \
-H 'anthropic-beta: agent-memory-2026-07-22'
```